A fitness-app team gave its Helm install of an MCP tunnel in Claude Enterprise the name `coach-tunnel`. A new hire is copying cleanup and diagnostic commands from another team's notes, where every line says `mcp-tunnel`, and asks whether they can run unchanged.

They can't. Those `kubectl` commands assume an install named `mcp-tunnel`, and an install with another name substitutes its own. Deleting the Secret that stores the setup token, which doesn't revoke the token, becomes:

```bash
kubectl -n coach-tunnel delete secret tunnel-setup
```

The forward proxy check changes the same way. After the rollout ends, the pods are listed, and once no old pod remains, the tunnel client's `doctor` command shows how each one connects to Anthropic:

```bash
kubectl -n coach-tunnel get pods -l app.kubernetes.io/component=gateway
kubectl -n coach-tunnel exec <pod> -c tunnel-client -- \
  /tunnel-client doctor --config /etc/tunnel-client/config/tunnel-client-config.yaml
```